Commits on a branch you switched to inside a Claude Code worktree are safe at exit, whichever way you answer. Suppose the worktree came with the branch `worktree-feature-auth`, but a different branch is now checked out and has moved beyond the commit where the worktree started. Choosing removal deletes only the directory and `worktree-feature-auth`, the branch Claude made with the worktree, and leaves the other branch intact. This is the "another branch is checked out" case of the keep-or-remove prompt Claude shows when an interactive session in a git-created worktree ends.